**Fill-in supports for Claim, Evidence and Reasoning**

Students writing a scientific explanation by hand can use a frame with blanks to complete. The science worksheet template in Anthropic's `k12-lesson-differentiation` skill (anthropics/k12-teacher-skills repository) prints sentence supports such as this one:

```
I claim ____. My evidence is ____. This supports my claim because ____.
```

For Claim, Evidence, Reasoning (CER) frames, the skill's science mapping asks for plain text whose blanks are sized for handwriting, positioned with the writing space of the task. In `differentiation.json`, the field that holds them is `shared.sentence_frames`.